**Q: My plugin's `PostToolUse` hook must be broken. Claude edited a file and I saw no output at all in the conversation. Shouldn't Claude Code tell me it ran?**

Silence doesn't mean failure here. In Claude Code, a `PostToolUse` hook that exits with code 0 leaves nothing in the transcript, so a hook that worked perfectly gives you no visible message.

You have two ways to confirm that it ran. One is debug logging. The other is checking the effect of the script itself. If your hook calls a formatter such as `scripts/format.sh` after each `Write` or `Edit`, ask Claude to edit a file and then look at whether that file was reformatted.